**Support reply: "I can't find Vertex AI under that name, and I see two Google Cloud offerings"**

Hello Tomas,

You asked which entry in Anthropic's docs applies to your Vertex AI project. Look for "Claude Models on Google Cloud (Google managed)". That is the name the docs give to Claude on Google Cloud Vertex AI.

The second entry, "Claude Models on Google Cloud (Anthropic managed)", is a different offering. Its feature availability is described separately, so a status that you read for Vertex AI tells you nothing certain about it.

Your colleague's AWS question has a similar shape. Claude Platform on AWS is operated by Anthropic and has same-day parity. Amazon Bedrock is a third-party platform, in the same group as Vertex AI and Microsoft Foundry. The two can differ: message threads (beta `message-threads-2026-08-12`) are in beta on Claude Platform on AWS and are not supported on Bedrock or on Vertex AI.

When you look up a feature for your platform, expect one of four statuses:

- **GA** (generally available), such as citations on Vertex AI.
- **Beta**, such as context editing on Vertex AI.
- **Not supported**, such as the web fetch server-side tool on Vertex AI.
- **Unconfirmed**, which means that the feature was not verified either way on that platform. It is not a statement that the feature is missing.

Read the notes beside a status as well. Web search is GA on Vertex AI, but only as the basic `web_search_20250305` tool.